A team with one service written in C# and another written in PHP could use an Anthropic SDK for Claude in both by September 8, 2025, with each SDK in beta at launch. PHP support had come first, on August 27, 2025, and lives on GitHub at `anthropics/anthropic-sdk-php`. September 8 was the launch date for the C# SDK, found at `anthropics/anthropic-sdk-csharp`.